Filtering by creation time looks like a natural way to find new Safety Cases, but it leaves gaps in the beta Safety Cases API, part of Anthropic's Compliance API. Once a case has been read, a `created_at` filter won't surface its closing or a later Safety Notice (a message from Anthropic). Even a newly opened case can slip past it. The filter that covers openings, closings, and new notices since a given time is `updated_at[gte]`.